`http://127.0.0.1:8400` is the base URL for the quickstart stack of self-hosted Claude Managed Agents. Export it so that the SDK and the `ant` CLI send their requests there:

```bash
export ANTHROPIC_BASE_URL=http://127.0.0.1:8400
```

The client also needs `ANTHROPIC_API_KEY` set to the server API key. A server deployed on Kubernetes uses the same pair of variables, with one extra condition: its port-forward has to stay running while you make calls.